A colleague has just asked Claude to pull a ticket from the company's help-desk MCP server, and the developer is scrolling through pages of container output to see whether the call arrived.

A Claude Enterprise MCP tunnel's proxy writes a `request completed` line with the server's status, so a filtered command finds it. Run it within 2 minutes of the call. On Helm, with the install name `mcp-tunnel`:

```bash
kubectl -n mcp-tunnel logs -l app.kubernetes.io/component=gateway \
  -c mcp-proxy --prefix --tail=-1 --since=2m | grep "request completed"
```

On Docker Compose, in the install's deployment directory:

```bash
docker compose logs --since 2m mcp-proxy | grep "request completed"
```

Pick the line whose `request_host` holds the connector's hostname and read `status`. Research preview tunnels in claude.ai support these instructions only on release 3.0.0 or later.